**Q: Since the whole idea is per-user config, do I have to generate a unique response for every Claude Desktop user? Honestly, everyone here gets the same settings.**

You don't. A bootstrap server, the HTTPS endpoint that supplies Claude Desktop's configuration, can validly return one default profile to every entitled user. Key the response on the caller only when the configuration actually has to differ, which means cases where you need per-user credentials, different model allowlists, or telemetry attribution.

"Entitled" still matters with a shared profile: the server authenticates each caller, checks them against your directory, and returns `403` to a valid token whose owner isn't entitled.